# Decision guide: choosing a parent-organization activity type

The Claude Compliance API's activity feed, `GET /v1/compliance/activities`, accepts an `activity_types[]` filter. The questions below each point to the type worth requesting.

**Did the Centralized Management setup move forward or stop?** Request `parent_organization_centralized_management_setup_updated`. It covers a setup being started, abandoned or completed, a change to the proposed administrators, and the force approval of the remaining organizations. The parent whose setup changed is in `parent_organization_id`.

**Where does a single organization stand on approving that setup?** Use `parent_organization_centralized_management_organization_updated`. It appears when the organization's approval changes and also when its administrators are reminded to approve. Its `parent_organization_id`, such as "parent_org_01HX...", is the parent running the setup.

**Did the parent leave centralized management?** That event is `parent_organization_centralized_management_unenrolled`. Besides `parent_organization_id`, it has an optional `members` array of the members whose parent-organization roles were revoked at unenrollment.

**Did an organization come under a parent?** Filter on `parent_organization_child_attached`. The newcomer's UUID is `attached_organization_uuid`, and the parent it joined is `parent_organization_id`.

**Who gained an admin role on the parent, or had one changed?** Ask for `parent_organization_member_updated`. An `action` of `added` means a new grant and `role_changed` means an existing role changed; `unspecified` is the third value. The `role` field is the one the user holds now.

**Who lost an admin role on the parent?** The answer is in `parent_organization_member_removed`. It gives `user_id` for the person, `role` for what they held when it was removed, and `parent_organization_id` for the parent whose admin roster changed.

Nominees and role holders are tracked by different types: a change to the proposed administrators is a setup activity, whereas a granted or removed role is a member activity.